**Q: Skipping federation for our MCP tunnel Helm deploy. I've noted the `tnl_` ID. Is that all I need to collect?**

No. An install without programmatic access (the manual path, with no Workload Identity Federation) needs three values from a tunnel created in the Claude Console: the tunnel ID (`tnl_...`), the tunnel token and the tunnel domain. The Console step can't be skipped, because the chart's setup hook creates a tunnel for you only with programmatic access.

Check your tooling as well. Besides `helm` and `kubectl`, the manual path uses `openssl`, version 1.1.1 or later. On this path you also generate the CA and server certificate yourself and register the CA in the Console. MCP tunnels on Claude Platform are a research preview that requires requesting access.